**Q: Our team is scoping an enterprise chatbot on the Claude API. The product manager figures the bot's personality will sort itself out once users start chatting. What should we set up first?**

Set up the system prompt first, and plan the character on purpose. In a role-based application, meaning one where Claude plays a defined persona such as an enterprise chatbot, keeping that character consistent takes deliberate prompting. It is a design task for your team.

Use the system prompt to define Claude's role and its personality. That definition is the foundation for consistent responses. Anthropic's example for an enterprise chatbot begins its system prompt with "You are AcmeBot, the enterprise-grade AI assistant for AcmeTechCo." It then lists the assistant's duties and the tone to maintain.